**`claude --desktop` with `--continue` or `--resume`**

With a Claude subscription, the Claude Code CLI's `--desktop` flag (v2.1.285 or later) can open an existing session in Claude Desktop. `--continue` picks the most recent conversation in the current directory, and `--resume` takes the session ID that `/status` shows.

```bash
claude --desktop --continue
claude --desktop --resume <session-id>
```

The `--resume` form prints `Opening session <session-id> in Claude Desktop`, opens the session in the app, and exits. A session name or transcript path doesn't work in place of the ID. Claude Code doesn't move a session that is open in another terminal or still running in the background.